**Design note: reducing latency in a long-running agent on the Claude API**

*Where the time goes.* In a multi-turn agent, the number of model calls is often the dominant latency term. Each call pays its own time to first token (TTFT), the wait before output starts. Making the agent loop efficient means issuing fewer calls and letting calls overlap.

*A second, separate lever.* The calls that remain can also start sooner. Without a message thread, every call re-uploads the whole conversation. With one (the `thread` request field), calls after the first carry only their new messages, which lowers client-observed TTFT on each of them. Reducing call count removes whole waits, while a thread shortens the waits that are left.

*A conflict to resolve by measurement.* This agent's history grows long, and long conversations are also what context editing and compaction are for. Context editing clears older content on the server, and compaction summarizes it. Where a thread excludes a technique that the agent needs, the design treats the thread and that technique as alternatives and times each. If the thread variant uses a substitute for the excluded technique, the model reads different content as a result, so recall is rechecked on the evaluation set.

*How the thread variant is tested.* Timing covers complete conversations, either on the evaluation set or in the application's own instrumentation. Single requests cannot stand in, because every follow-up call on a thread depends on the previous response's ID. Prompt caching, which skips reprocessing a repeated prefix, stays on in the threaded and unthreaded versions alike.